# The life of a thinking block on Claude Haiku 5.5

A thinking block is a content block of type `thinking` in a Claude API response. Following one through a conversation shows four behaviors that an application moving from Claude Haiku 4.5 has to account for.

**It appears unasked.** Claude Haiku 5.5 has adaptive thinking enabled by default. A plain request with no thinking settings can come back with one or more thinking blocks ahead of the answer. Parsers that treat block zero as the reply break here, and the remedy is to choose blocks by their `type` field.

**Its text is withheld.** By default, Claude Haiku 5.5 omits the thinking text, which differs from Claude Haiku 4.5. An application that wants to show or log it sets `thinking.display` to `"summarized"` and receives summarized thinking.

**It can be sent back, under two conditions.** The first concerns history: altering an earlier turn invalidates the thinking blocks, so a conversation that returns them to the API must only ever grow at the end. The second concerns ownership: a block works in the account that produced it or in an account linked to that one, and nowhere else. The ownership rule comes into play only when stored conversations are replayed through a different account, and each such conversation should go through the account that generated it.

**It lingers.** Claude Haiku 4.5 held on to the thinking blocks of the latest turn only. Claude Haiku 5.5 keeps those of every earlier assistant turn in context, where they are counted as input tokens. In a thirty-turn chat, blocks from turn one are still present at turn thirty. Thinking block clearing is the feature that removes the older ones.